To confirm which organization a Claude Console session is showing, glance at the bottom-left corner of the sidebar. A session that began on the AWS Console service page, by selecting **Admin** or **Developer**, clicking **Sign in**, and following the JWT-backed redirect to `platform.claude.com`, is scoped to your Claude Platform on AWS organization. If it was your first sign-in, your console user was provisioned at that moment. The label marking such a session reads **Account managed by AWS**.